**Subagent dispatch in estate-and-tax-brief**

The estate-and-tax-brief skill in Anthropic's Claude for Financial Advisors plugin tells Claude to send its data reads, Steps 1 through 4, as `claude-for-financial-advisors:source-extract` subagents in a single message. Each read gets one call, run in the foreground so that every result returns within the turn:

```
Agent(claude-for-financial-advisors:source-extract)
run_in_background: false
```

There is one read for the CRM, one for the estate plan and one for the tax look-back, both of those from Wealth.com, and one for each connected custodian, portfolio or alts platform.